**Q: If I miss a few questions during the commercial-legal cold-start interview, it tells me before saving my profile, right? I'd hate to find blanks weeks later.**

Right. Before writing the practice profile (the team configuration the interview produces), the cold-start-interview skill in anthropics/claude-for-legal tells Claude to review the interview and list every question that was skipped or answered with a placeholder. It singles out the playbook positions, the "one thing" (your deal-breaker) and the seed agreements (your signed sample contracts). Claude then asks, "Want to fill any of these now, or leave them as placeholders?" and waits. Silent gaps are forbidden: each placeholder should be your deliberate choice to skip, not a question that scrolled past.